**Prompt review: the outside counsel request for Claude Cowork**

The prompt under review asks Claude Cowork to examine a law firm's billing for an in-house legal team:

```
Pull the billing and matter data for this firm from the connected matter system. Flag entries that are off-pattern against our billing guidelines, list every matter drifting against its budget with the variance and driver, and draft the talking points for the relationship-partner conversation.
```

**"off-pattern against our billing guidelines"**: Keep this wording. It ties each flag to the company's own rules, for instance its block-billing rule or its staffing rule, and not to a generic textbook standard.

**"with the variance and driver"**: Both nouns do work here. The variance is the number by which a matter has drifted from budget, and the driver is the reason. Asking for both means each row names the activity that pushed the matter over, which is the subject the partner conversation is about.

**"draft the talking points"**: Closing on the deliverable is deliberate. It converts the analysis into the prep that the team would write anyway, so the partner conversation starts from substance.

**Two suggested improvements**

First, place a prior partner-review memo in the working folder that Claude reads from. Claude then matches that memo's structure and tone. Second, append this instruction:

```
flag anything you're not confident about
```

The added line shows which entries to verify against the invoice before raising them with the firm.